**Q: Which fields arrive when Claude wants to save a fresh note, and what do I send back once it's written?**

In the Claude API memory tool (`memory_20250818`), new files come from the `create` command. Besides `command`, the input in the `tool_use` block carries two fields: `path`, the location under `/memories`, and `file_text`, the content of the file.

```json
{
  "command": "create",
  "path": "/memories/release_plan.txt",
  "file_text": "Release plan:\n- Freeze branch on Monday\n"
}
```

The tool is client-side, so your handler validates the path, writes the text to storage you control, and answers in a `tool_result` block. The recommended success string is `"File created successfully at: {path}"`, which here becomes `File created successfully at: /memories/release_plan.txt`. Claude reads whatever text you return, so other wording is allowed.